# Loud and quiet mistakes with server-side fallback

Mistakes with server-side fallback, the Claude API beta (`server-side-fallback-2026-07-01`) that retries refused requests on another model, fall into two groups. The loud ones stop the request, and the quiet ones let it succeed with a misleading result.

## Loud mistakes

Errors on the `fallbacks` field are 400 `invalid_request_error` responses. Four concern the contents of entries:

- **A request-level field on an entry.** Entries accept `model`, `max_tokens`, `output_config`, `speed` and `thinking`. Anything else yields `fallbacks.{index}: '{field}' is not a supported field` and has to come off the entry.
- **`between_tools` on an entry.** An entry's own `thinking` can't have that type. Move it to the top-level `thinking`, or choose a different type for the entry.
- **A repeated model.** Two entries that resolve to the same model produce a message ending `duplicates an earlier entry in the fallback chain.` Keep one of them.
- **An invalid override.** If applying an entry's settings makes the request invalid for its model, the message starts `the effective fallback request for '{entry}' is invalid`. Adjust the field as `{reason}` directs.

## Quiet mistakes

- **An ignored setting.** A fallback answer may disregard the effort or thinking setting; the fix is to set the field on the `fallbacks` entry. A value that the fallback model doesn't support is replaced by that model's default, with no error raised.
- **A wrong model label.** In a stream, `message_start` names the requested model before any mid-stream fallback happens. Code that trusts it credits the wrong model. The last `fallback` block's `to.model` holds the right name.